Claude Code usage can be reported under a claude.ai Project, and two keys concern which one. An organization sets its default Project for usage reports with `attributionProjectPolicy`, valid only in the managed settings it deploys. To name the Project for your own usage, set `attributionProject` in `~/.claude/settings.json`, `.claude/settings.json`, `.claude/settings.local.json` or managed settings.